An httpx read timeout ends a Python client's stream from a Claude Managed Agents session, and the agent keeps emitting events while the client is away. Opening the Server-Sent Events stream again will not bring those events back, since each connection starts from the moment it opens and nothing earlier is resent. The same holds for any brief network failure. Recovery comes from the session's stored history, fetched like this:

```python
history = client.beta.sessions.events.list(session_id=session_id)
```